**Decision guide: which key should read Connector Requests?**

The Claude API's Get Connector Request endpoint, `GET /v1/organizations/connector_requests/{directory_connector_id}`, fetches the Connector Request an organization has for a single directory connector. It belongs to the beta Connectors API, offered to Claude Enterprise organizations only. Three scopes are accepted, and the choice depends on which organization you need to read.

**You are reading the organization the key was created in.** Any accepted credential will do:

| Credential | Scope | Condition |
|---|---|---|
| Admin API key | `read:connectors` | None stated for the scope |
| Admin API key | `read:org_audit` | None stated for the scope |
| Compliance Access Key | `read:compliance_org_data` | Accepted only while the Compliance API is enabled |

**You are reading a child of a parent organization.** Pick a `read:org_audit` or `read:compliance_org_data` key that was created for all of the parent's linked organizations. Such a key can name a child in the optional `organization_id` query parameter, by UUID or by `org_`-prefixed ID, and the endpoint then reads that child in place of the key's own organization.

**Your key is anything else.** A `read:connectors` key, or a key with one of the other two scopes that was not created for all linked organizations, cannot cross into another organization. It may send its own organization's ID as `organization_id`, and naming any other organization returns a 404.

**Your key has no organization of its own.** For this key `organization_id` is required on every request.

Whichever key you select, send `anthropic-beta: ce-connectors-2026-09-16` with the call.